On Monday, a lab technician's laptop was running the desktop Claude app with the settings her university's administrators had entered on claude.ai. Overnight the endpoint team pushed an updated device profile, and after she relaunched on Tuesday those settings were no longer in use.

The administrator looking into it should read the new MDM profile. When a device's profile contains a key that restricts the deployment mode, Claude Desktop on third-party (3P) ignores the Enterprise Admin Console, the browser-based configuration under **Organization settings** on claude.ai. This holds even for a device that already moved to the console's configuration: it stops using that configuration at its next launch, which matches the Tuesday timing. If the laptop is meant to follow the console, its profile must not carry such a key.